# Worked example: permissions for a session viewer on Claude Platform on AWS

A developer is building an internal viewer that lists sessions, shows each one's conversation history, and later gains a reply box. Claude Platform on AWS authorizes each route through an AWS IAM action prefixed `aws-external-anthropic`.

**Identify the workspace.** The viewer sends a tagged workspace ID (`wrkspc_...`) in the `anthropic-workspace-id` header. That value is also the resource segment of the ARN for the `workspace` resource type. The ARN's region is never blank and equals the workspace's bound region:

```text
arn:aws:aws-external-anthropic:{region}:{account-id}:workspace/{workspace-id}
```

**Version 1: browse.** The index page calls `GET /v1/sessions`, which needs `ListSessions`. The detail page needs only `GetSession`, which covers session metadata, the event stream that holds the conversation history (`GET /v1/sessions/{id}/events` and `GET /v1/sessions/{id}/events/stream`), session resources, and session threads with each thread's events and stream. `AnthropicReadOnlyAccess`, `AnthropicInferenceAccess` and `AnthropicLimitedAccess` pick up `GetSession` through their `Get*` wildcards, while `AnthropicSelfHostedEnvironmentAccess` grants it explicitly.

**Version 2: reply.** Sending an event with `POST /v1/sessions/{id}/events` requires `UpdateSession`. The grant is broad. It also authorizes `POST /v1/sessions/{id}`, adding or deleting session resources, and archiving session threads. Denying `aws-external-anthropic:Create*`, `Delete*` or `Archive*` does not narrow it, since all of those writes map to `UpdateSession`.

**Left out.** The viewer never starts, archives or removes a whole session, so three of the six session actions stay ungranted: `CreateSession` (`POST /v1/sessions`), `ArchiveSession` (`POST /v1/sessions/{id}/archive`) and `DeleteSession` (`DELETE /v1/sessions/{id}`).